C# developers can't examine a tool result between its creation and its delivery to Claude, since the beta tool runner offers no such hook in that SDK. The wording of a failure is therefore decided within the tool itself. To send a `tool_result` that has `is_error: true` and content of your choosing, throw `BetaToolError` from the tool body.

```csharp
throw new BetaToolError("Weather service unavailable");
```